Reviewing a plugin made with **Create with Claude** is a check to do before relying on it in claude.ai or the Claude desktop app. Go to the your plugins page and select the new plugin to open it. Read the skills, commands, and connectors it contains. Then, if any connector is bundled with the plugin, sign in to that connector from the plugin's page.